**Self-hosting AV libraries for a Component View meeting**

When an app self-hosts the AV libraries used by the Zoom Meeting SDK for Web, Component View (the SDK's embeddable mode) needs a custom path to them. That path is supplied as a string in the `assetPath` option of `client.init()`. In the zoom-meeting-sdk-web skill's option list, it sits beside `webEndpoint`, also a string, and the pair is labeled as being for ZFG, short for Zoom for Government.

```javascript
// For ZFG, inside client.init({ ... })
webEndpoint: string,
assetPath: string,
```